**Q: Someone told me Kodif's engineers have Claude help with the prompts themselves. True?**

True. A prompt is the set of instructions given to a model, and engineers at Kodif, the customer support automation platform that uses Claude in Amazon Bedrock, particularly valued Claude's prompt improvement capabilities. Anthropic's case study says these capabilities help optimize and refine prompts automatically. Kodif's engineering team also noted that Claude can recommend improvements to prompts, which in their view raises quality further. The case study does not attach this observation to a specific Claude version; Claude 3.5 Sonnet is the only model it names, in a remark about accuracy.